Claude Desktop has a prompt for renamed or moved folders on Macs running macOS 14 or later. When a folder that you connected to a cloud session gets a new name or place, the app can locate it again and ask whether the session should keep it connected. Accepting spares you from connecting the folder a second time. For Anthropic-hosted cloud sessions the prompt needs Claude Desktop 6.6395.0 or later, and it isn't offered on Windows, Linux, or macOS 13 or earlier.